Two omissions can make a self-hosted Claude Managed Agents (beta) worker seem absent. The first affects hand-written workers: polling for work without the `Anthropic-Worker-ID` header keeps them out of the count. The second affects workers that use an environment key: their host may lack `ANTHROPIC_ENVIRONMENT_ID` or `ANTHROPIC_ENVIRONMENT_KEY`. The symptom that should send you to both checks is a queue stats response where `workers_polling` never rises above 0.